A platform engineer named Tomasz supports a team whose AWS tokens need renewing. Some developers renew them by logging in by hand, while others rely on a script that fetches credentials quietly. He wants the team's coding tool to handle both styles.

Claude Code, Anthropic's terminal coding tool, addressed this in version 1.0.53 with two helper script settings for AWS token refresh. They differ in whether the work happens in the foreground or the background:

- `awsAuthRefresh` is for foreground operations, such as `aws sso login`.
- `awsCredentialExport` is for background operation, with an STS-like response.

For the developers who sign in themselves, Tomasz reaches for `awsAuthRefresh`. For those whose script returns credentials in an STS-like form behind the scenes, `awsCredentialExport` is the matching setting. Both arrived in the same release, 1.0.53.